Which Sonnet model can receive a `role: "system"` entry partway through `messages` on Amazon Bedrock (not the separate `bedrock-runtime` listing)? Claude Sonnet 5.5 can, while Claude Sonnet 5.6 isn't listed, and neither are Claude Opus 5.6, Claude Fable 5.2 or Claude Mythos 5.2. The other eight supported models are Claude Opus 5.5, 5 and 4.8, Claude Fable 5.1 and 5, Claude Mythos 5.1 and 5, and Claude Haiku 5.5. Only the Messages API is covered, with no Managed Agents entry, in this platform's availability for mid-conversation system messages.